**Q: I'm writing my backend in Node and have never signed a JWT by hand. Could you show me what generating the token for Zoom Scribe looks like?**

The Scribe skill in the partner-built Zoom plugin (in `anthropics/knowledge-work-plugins`) gives this example, built on the `jsrsasign` library:

```js
import { KJUR } from 'jsrsasign';

export function generateJWT(apiKey, apiSecret) {
  const iat = Math.round(Date.now() / 1000) - 30;
  const exp = iat + 60 * 60;
  return KJUR.jws.JWS.sign(
    'HS256',
    JSON.stringify({ alg: 'HS256', typ: 'JWT' }),
    JSON.stringify({ iss: apiKey, iat, exp }),
    apiSecret,
  );
}
```

`KJUR.jws.JWS.sign` receives four arguments: the algorithm `HS256`, the header, the payload and the secret. In the payload, `apiKey` becomes the issuer claim `iss`. The `iat` value is the current Unix time in seconds minus 30, and `exp` is `iat` plus 60 * 60 seconds, which is one hour. The result is the bearer token for Scribe requests.